Wen is defining typed structs for a hobby chat client that fills a dropdown with available Claude models. She modelled only the array of models and now wonders what else sits at the top level of the response body.

The Claude API's List Models response (`GET /v1/models`) has four top-level fields. Next to `data`, the array of models, come three that serve pagination, meaning reading the list one page at a time:

- `first_id`, a string or null
- `last_id`, a string or null
- `has_more`, a boolean

Both ID fields need a nullable type in her structs, while `has_more` is always true or false. With the model entries left out, the outer shape looks like this, using placeholder IDs:

```json
{
  "data": [],
  "first_id": "first_id",
  "has_more": true,
  "last_id": "last_id"
}
```